The `!` prefix in Claude Code agent view turns the dispatch input into a way to launch shell commands. Agent view, opened with `claude agents`, is the screen for background sessions and is in research preview, so its interface and shortcuts may change. Type `!` as the first character of the input at the bottom and it shows as a prefix. Everything typed after it is the command, and pressing `Enter` starts that command as a background job.